A Claude Code cloud session does not stay up indefinitely. After a period of inactivity it stops, and the cloud VM it was running in is reclaimed. Reopening the session restores your conversation history. Background work that was still running at the moment it stopped is not restored, so that work is gone when you come back.